**I've built plenty of forms by hand, and my guess is that an AI form plugin like Tally for Claude stops at question text, with nothing for styling, layout or logic. Am I wrong?**

You are, judging by the tool list. The Tally plugin's listing in the Claude marketplace includes five tools whose names point beyond question text. One is named for logic, `apply_logic`, and one for column layout, `set_column_layout`. A third, `extract_brand`, refers to branding. The last two concern custom CSS, the stylesheet language that controls appearance: `inspect_custom_css` and `update_custom_css`. All five are among the 24 tools that the plugin lists.